**Q: Asking Claude to review code it just wrote feels like letting a student grade their own exam. Can Claude Code give me a second pair of eyes?**

Yes. In the Claude Code terminal, run:

```text
/code-review
```

The command reviews the diff in a fresh subagent, meaning a separate Claude worker apart from your main conversation. That subagent hasn't seen your conversation, so the work gets checked by someone who didn't write the code.

This is one of several ways to check Claude's work. The others are putting a check in the prompt, setting a condition with `/goal`, and configuring a `Stop` hook that runs your script when Claude tries to end its turn.